**Code review: a Python helper for Claude API on-demand compaction**

A pull request adds a helper that uses on-demand compaction, the beta feature that returns a summary of a conversation on request. The submitted code uses the Anthropic Python SDK:

```python
from anthropic.types.beta import BetaMessageParam

def compact(client, history: list[BetaMessageParam]):
    return client.beta.messages.create(
        model="claude-opus-5-6",
        max_tokens=500,
        betas=["compact-2026-09-04"],
        messages=history,
        compaction={"type": "summarize"},
    )
```

**Approved: call shape.** The method `client.beta.messages.create`, the `betas` value and `compaction={"type": "summarize"}` are correct. Sending `history` as it stands in a dedicated call is right too, because a compaction request sits apart from the conversation's regular turns.

**Change requested: `max_tokens`.** The author sized 500 for a short paragraph. This limit covers the whole call, so any thinking counts against it along with the summary. Raise it to leave space for a long summary:

```python
        max_tokens=16000,
```

**Change requested: system prompt and tools.** The application's normal turns include a system prompt and tool definitions, yet this helper sends only the messages. A compaction request should carry the same system prompt and tools as the rest of the conversation. Omitting them is appropriate only when the conversation has none.

**Author's question: could including tools trigger a tool run during summarization?** No. The summarization call reads the definitions and never executes a tool. It works with the model, system prompt, tools and thinking settings of the request, so whatever this helper passes is what the summarizer operates with.